A database administrator at a gym chain is asked to connect a reporting agent. The quickest route is an existing service account that can read and change everything, and she hesitates before handing it over.

Anthropic's "Zero Trust for AI Agents" guide supports her caution. Its rule is "Least Agency and deny by default, at all times." Even within permitted actions, an agent should access only the systems necessary for its function, whatever the underlying account technically permits.

The guide says the best way to achieve this is to limit the access of the accounts provided to agents. For database access via API with certificate-based authentication, she would grant read access only, unless the agent needed write access, and restrict reads to the data its duties require. If the agent were compromised or the credentials stolen, the blast radius would then be severely limited.